Gardeners who use a plant care app keep asking where its pruning advice comes from. The developer's workaround, matching sentences in the reply against stored guides afterwards, often picks the wrong guide. While noting down the properties of a replacement, he reaches the HIPAA status and wants it recorded correctly.

The replacement is the search results feature on Claude Platform. Each guide is sent to the Messages API as a block like this one, and citations return its source and title:

```json
{
  "type": "search_result",
  "source": "https://example.com/guides/roses",
  "title": "Pruning Roses",
  "content": [{ "type": "text", "text": "Cut just above an outward-facing bud." }],
  "citations": { "enabled": true }
}
```

Search results are eligible for HIPAA readiness, and the applicable endpoint is `/v1/messages` with a `search_results` source. HIPAA is a separate status from zero data retention. The feature is eligible for that too, but there restrictions apply to Covered Models, while the HIPAA status is simply "Eligible".